**Briefing: the four components of the Workday Developer Agent plugin**

Workday Developer Agent is the agent that Workday built specifically for developing Workday Extend apps. The Workday Developer Agent plugin for Claude Code connects Claude to it: when a developer asks Claude to create, scaffold, edit or fix an Extend app in a project that is open in VS Code or Cursor, the task goes to the Developer Agent, which performs the file work. Four parts are included in the plugin.

| Component | What it does |
|---|---|
| Skill | Tells Claude when to delegate |
| Local MCP server | Is started through the Workday CLI (`wdcli`) |
| Session start hook | Checks whether Claude Code was opened in an Extend project |
| `/dev-agent-doctor` command | Checks the `wdcli` install, sign-in and IDE extension |

Delegation, the handing of a task from Claude to the Developer Agent, is the subject of the skill, which supplies the guidance on when a handoff should happen.

Two components involve `wdcli`, the Workday command-line tool. The MCP server runs locally and is started through it, and `/dev-agent-doctor` includes the tool's installation among its checks.

The hook and the command both perform checks, but of different things. The session start hook looks at whether the developer launched Claude Code in an Extend project. The `/dev-agent-doctor` command looks at the setup, and it is the one a developer runs when the Developer Agent isn't reachable.